**Q: I'm the Owner of our Claude org, and the Claude Tag setup page wants a pairing code. Where do I get it, and what comes after?**

The code comes from Slack. Send this message there:

```
@Claude connect
```

You'll receive a pairing code. Enter it on the setup page at `claude.ai/admin-settings/claude-tag` to pair your Slack workspace with your Claude organization. Three steps follow: choose a monthly spend limit (the cap on how much of the organization's usage balance Claude Tag can use), add Claude to channels, and launch. Connecting external services comes after launch. Only an Owner can run this setup, on a Team or Enterprise plan.